**Five wrong assumptions about the Plugins API, corrected**

The Plugins API manages plugins for Claude Enterprise organizations only; Claude Console organizations and organizations with HIPAA readiness enabled cannot use it. These beliefs sound reasonable and lead to bugs.

**"Once a version is served, members have the plugin."** Serving and availability are independent. Installation settings decide who can use a plugin, and a plugin created through the API inherits its marketplace's default. Unless someone has set that default, it is `not_available`.

**"A pinned plugin cannot change without my pipeline."** The pin reliably stops your own uploads from being served. A version that an administrator saves in claude.ai is not always stopped and can end up served.

**"Group settings stack on top of the organization's setting."** A group's value replaces the organization-wide one for that group's members. With the organization at `required` and a forgotten group setting of `available`, those members remain on `available`.

**"If `updated_at` hasn't moved, nothing happened."** The timestamp normally reflects new content or a new served version, yet it can miss three things:

- A change only to `content_scan` (the scan result), such as a verdict that arrives late.
- A waiting version, one stored but not yet served. It moves `updated_at` when it becomes served, not necessarily when stored, so compare `latest_version_id` with the previous run's value.
- A plugin removed by a Git synchronization or an account deletion. No event is produced, and only its absence from the full list reveals it.

**"Reviewed versions must be downloaded again every night."** A version's files never change. A fresh download is needed only when the version's `content_scan` differs from what it was at the time of review.